**We run Claude on two clouds. Same key management service for both EFS setups?**

*One team uses Claude Platform on AWS, and another uses Claude Models on Google Cloud (Anthropic managed).*

No, each team uses its own cloud's key service. For customer-managed encryption keys (CMEK) with Enterprise Frontier Safeguards (EFS, in beta), the pairing is:

- **Claude Platform on AWS:** AWS KMS.
- **Claude Models on Google Cloud (Anthropic managed):** Google Cloud KMS.

The customer-owned buckets follow the same split, with Amazon S3 for the first team and Google Cloud Storage for the second. Before either team attaches a customer-managed key, have them check which features it turns off, because attaching a key is permanent.